**What the Code Alignment Check displays**

The Code Alignment Check, Step 7 of the Intake & Assessment subskill in the Prior Authorization Review skill (anthropics/healthcare), ends with a summary for the user. After the submitted ICD-10 diagnosis codes are compared with the coverage policy's codes, the skill tells Claude to show which codes match the policy's covered indications and which are secondary or comorbidity codes. Claude is also told to confirm that the primary diagnosis is covered.